An Admin API key will not work for looking up the workspaces in which a federation rule is enabled through the Claude API. The credential that does work is an OAuth access token scoped to `org:admin`. This requirement belongs to the List Federation Rule Workspaces endpoint, which is reached with a GET request to `/v1/organizations/federation_rules/{federation_rule_id}/workspaces` and takes only that kind of token.